**Q: The MCP Inspector shows a Server Card for my server, but how do I know which copy it fetched and from where?**

Read the **Source** line in the Server Card section of **Connection Info**, available for Streamable HTTP or SSE connections in the web client of Inspector 2.21.0 and later. For the card, the JSON document that describes your remote server, that line reports:

- whether it came from the source saved at import or from the reserved `<server URL>/server-card` location
- where it came from: the same origin, or every origin that a redirect passed through
- whether the fetch used HTTPS
- when the fetch happened
- the card's `ETag`

If a redirect carried the request through other origins, each of them appears there.